**Troubleshooting: a repository skill is missing from a Claude Managed Agents session**

*Symptom.* A session mounts a GitHub repository, but the agent does not list a skill that exists in it. This entry covers the Claude Managed Agents beta (`managed-agents-2026-04-01`) on Anthropic-hosted `anthropic_cloud` environments. Self-hosted sandboxes do not clone GitHub repositories and discover no repository skills.

*Cause 1: the file is in the wrong place.* At session start, the scanner announces only `.claude/skills/<name>/SKILL.md` at the repository root. It ignores all three of these:

- `.claude/skills/SKILL.md`, which has no subdirectory
- `.claude/skills/a/b/SKILL.md`, which is nested one level too deep
- `skills/<name>/SKILL.md`, which lacks the `.claude` parent

Move the file to the exact layout.

*Cause 2: the skill was pushed after the session began.* Discovery runs once, at start, and the result is persisted for that session. A mid-session push changes nothing for it. Create a new session against the repository to pick up the skill.

*Cause 3: the repository has more than 64 skills.* Only the first 64 skill directories are announced. The remainder are dropped with no error, so nothing flags the loss. Keep the skills that sessions depend on few in number and early among the directories.

*Cause 4: the skill lives inside a package.* A file such as `packages/foo/.claude/skills/lint/SKILL.md` is not announced at start. It surfaces lazily: after the agent opens a file under `packages/foo/` with the built-in `read` tool, `lint` becomes available for the rest of the session. If the agent viewed that file with `cat` through bash, the discovery did not fire, because only the `read` tool triggers it.